**Block nonessential telemetry** is a switch on the **Telemetry & updates** page of the Enterprise Admin Console, one of the pages under **Organization settings > Desktop 3P**. It reaches beyond Claude Desktop: if it is on, Claude Code turns off its automatic updates for developers who are signed in to the organization. An admin should check this value before turning on sign-in from Claude Code.